**Strange thing: I ran Claude Code in my terminal and my skills from the desktop app were there. I thought the two were totally separate. We use Claude Desktop on 3P.**

They can share extensions, and what you saw is expected. With Claude Desktop 20.24353.0 or later on third-party (3P), Claude Code 2.1.359 or later in a terminal also loads the skills and plugins you have in Claude Desktop. The condition is that Claude Code uses the same model provider and account as the desktop app. Claude Code can also load the organization's remote managed MCP servers, the remote connectors your administrator provides, unless your organization uses the Enterprise Admin Console. An administrator who doesn't want this sharing can turn it off in Claude Code managed settings.